Teams that work on networking platforms, databases or storage infrastructure deal with complex enterprise codebases. Giving those teams an AI expert that understands their code is the purpose of the development tools made by Augment Code, a small North American software company. According to a customer case study published by Anthropic, Augment does this with Claude, which it uses on Google Cloud.